At an architecture practice, Kenji labels a new Claude project with the office name "Riverside." The label normally takes whatever anyone types, and an older project still shows that same name, yet his request is refused.

The Claude API's beta project tag error here is `tag_value_archived`, with HTTP status 400. The tag key, meaning the label, accepts any value except the archived values on its list, and the submitted value is one of those. Only a project that already has the value can keep it, which explains why the older project still carries "Riverside" while the new one cannot take it.

The documented fix is to use another value. In the response, the `details` object is `BetaTagValueArchivedErrorDetails`, and it carries `error_code: "tag_value_archived"`.